**One conversation, three requests: tracking thinking blocks on Claude Haiku 4.5**

A single tool-using exchange on the Claude API takes several requests, and Claude Haiku 4.5 treats earlier thinking blocks (the reasoning it returned before acting) differently depending on the last user message. The table follows a weather conversation in which the client always sends every block back.

| Request | Newest user message | Earlier thinking in the history | What happens to it |
| --- | --- | --- | --- |
| 1 | "What's the weather in Paris?" | None | Nothing to keep or strip |
| 2 | `tool_result` | thinking 1 | Kept, billed as input |
| 3 | New text | thinking 1 and thinking 2 | Both removed, not billed |

**Request 1.** Claude Haiku 4.5 thinks and calls a tool, returning `[thinking 1] [tool_use]`.

**Request 2.** The client returns the tool's output. A `tool_result` arrives in a user message, yet the turn is still in progress, so thinking 1 stays in the context. The reply is `[thinking 2] [text]`.

**Request 3.** The user types something new. This text message, and no earlier event, triggers the removal of both blocks. What the client transmitted and what the API works from are now different:

```text
Sent:      Assistant: [thinking 1] [tool_use]
Processed: Assistant: [tool_use]

Sent:      Assistant: [thinking 2] [text]
Processed: Assistant: [text]
```

The API handles request 3 as though neither block had ever been part of the history, and the prompt cache for messages misses starting where thinking 1 used to be. The stripped blocks take no room in the context window.

Claude Sonnet 4.5, Claude Opus 4.1, Claude Opus 4, and Claude Sonnet 4 follow the same sequence by default on platforms that still serve them.